Because a dynamic workflow in Claude Managed Agents proceeds in the background, with many agents working in phases, a developer needs some signal about the run. The platform supplies it in the form of events. An application following a job over hundreds of documents, for example, looks for the events that concern the run, and these are the ones named with this pattern:

```
workflow_run.*
```